Priya, a machine learning engineer, suspects a bug: her terminal bar says 63% of her spending cap is used, yet the dollar figure beside it works out to a little less. Her Claude Code status line script reads `rate_limits.spend_limit` from the JSON on stdin, behind a Claude apps gateway with spend limits, and its fields arrive on separate schedules. `used_percentage` comes with every response. Claude Code reads `used_usd`, `limit_usd`, and `period` from the gateway in a separate request, about every five minutes while she sends requests. The dollar amounts can therefore be about five minutes older than the percentage, and the two may briefly disagree. Her script needs no fix. Those three fields require v2.1.284 or later on both Claude Code and the gateway, and `used_usd` is an estimate, not a billed amount.